An accuracy drop that nobody noticed or agreed to is the outcome Claude API cost work has to rule out. If reducing effort would cut spend, the person deciding sees two things together: the saving and the quality loss that was actually measured. The change goes in only after a clear yes. This rule of measured quality cost plus explicit acceptance governs every tradeoff lever, the class that covers budgets, effort, model choice and multi-model architectures.